Wen builds an admin dashboard for a game studio's Claude Enterprise organization. One button removes an access group. Her error handler covers status 400, but a 403 would fall through and show a blank message.

She needs a 403 branch. The button calls the Claude API's beta Delete RBAC Group endpoint, `DELETE /v1/organizations/rbac_groups/{rbac_group_id}`, which deletes a role-based access control group and is available to Claude Enterprise organizations only. This endpoint can fail with HTTP status 403 and the code `sandbox_egress_restricted`, delivered as the value of `error.details.error_code` in the response body. It is the only endpoint-specific code with status 403; the other two, `rbac_group_grants_owner_access` and `rbac_group_owner_access_unconfirmed`, use 400. Wen checks `error.details.error_code` for `sandbox_egress_restricted` instead of assuming it from the status, since the general HTTP errors can also be returned.